**Q: I assumed I had to hook up Salesforce before Claude could do contract intake for revenue accounting. True?**

That's mistaken. In contract to ledger extraction with Claude Cowork, where Claude pulls ASC 606 revenue recognition fields from executed contracts into an intake sheet, the Salesforce connector is optional. Its role is a cross-check: Claude compares the deal terms in the contract against what the Salesforce opportunity record says was sold. Add it if you want that comparison as part of intake, and leave it out if you don't. As with any connector, you control the permissions and access that Claude gets.